Where does an organization decide which groups can reach its Security posture page through a custom role? In claude.ai, both the role and its group assignment are handled in one place. The permission itself is chosen on the role's **Admin permissions** tab, either through the **Owner access** row or, if custom roles have it, through the **Security posture** row set to **Can view** or **Can manage**. All of this lives under **Organization settings** on the Roles settings page, https://claude.ai/admin-settings/roles. Access reaches only members with the **Custom** role type.